With his folders ready, Daniel, a finance systems analyst building a Claude Code plugin, is unsure what belongs in the main file and how long it should run. The workflow in plugin-dev's skill-development skill (anthropics/claude-plugins-official) lists three things for SKILL.md, the required file of every skill.

First comes frontmatter, the YAML metadata at the top, with a third-person description and trigger phrases, meaning words a user would say. The `name` and `description` determine when Claude uses the skill. One example given is:

```yaml
description: This skill should be used when the user asks to "create a hook", "add a PreToolUse hook", "validate tool use", or mentions hook events. Provides comprehensive hooks API guidance.
```

Second is a lean body of 1,500-2,000 words in imperative form. Third are references to the supporting files, so that Claude knows they exist. Afterwards Daniel adds the references/, examples/ and scripts/ contents as needed.